An engineer at an asset manager is tracing how a funding recap turns into an actual slide file, and he wants to know which instructions govern the file-building step. In the funding-digest skill of the S&P Global plugin (Anthropic's anthropics/financial-services repository), that step relies on a nested skill, meaning a second instruction file that the first one points to.

The skill tells Claude to read this file before generating the PowerPoint:

```
/mnt/skills/public/pptx/SKILL.md
```

It also names that file's sub-reference, `pptxgenjs.md`, which is for creating a presentation from scratch. The pointer is there because the skill's output is a one-slide PPTX briefing. The order matters to the engineer's trace: the nested skill is read first, and the slide is generated afterward.